`toolPolicy` is an optional part of a managed MCP server's entry in Claude Desktop on 3P, where a managed server is a connector that the administrator deploys to users' devices. It assigns a permission to individual tools by name, and the accepted values are `allow`, `ask`, and `blocked`. The entry below allows one tool and blocks another:

```json
{
  "name": "internal-search",
  "transport": "http",
  "url": "https://mcp.example.corp",
  "oauth": true,
  "toolPolicy": { "search": "allow", "delete_document": "blocked" }
}
```